A `tool_use` block in the final message from a Claude API stream helper may have only part of its input, so its presence alone is no reason to execute the tool. With structured outputs on Claude Opus 5.6 and Claude Sonnet 5.6, even a response that succeeds may include fewer calls than the model made. Safe execution depends on two checks: a streamed response has reached `message_stop`, and `stop_reason` equals `tool_use`.